**When checking an Access Transparency event against its inclusion proof, which version byte do I put in front of the JSON?**

Possibly more than one. With the Claude Compliance API's transparency log (beta), look at which optional fields the served event has as strings. Rebuild the leaf entry under every version whose field set includes all of them, and under no other version. If the event has no optional field, every version qualifies.

For the two versions `0x01` and `0x02`:

- **No `user_profile_id`:** build both entries. Their JSON is identical and only the first byte differs.
- **`user_profile_id` served as a string:** build only the `0x02` entry.

Hash each candidate. The event verifies when its inclusion proof, the evidence that a leaf is in the log, matches the leaf hash of any one candidate.